# mcpdo private

`mcpdo private` switches a shell to private mode in the MCP Inspector's mcpdo tool (v2):

```bash
eval "$(mcpdo private)"
```

It creates a fresh `0700` directory under `$TMPDIR/mcp-conn-<uid>/` and exports `MCP_INSPECTOR_DAEMON_DIR` and `MCP_INSPECTOR_DAEMON_TOKEN`, giving the shell its own daemon and connections. Because `$TMPDIR` can be shared, the parent directory is checked for ownership and symlinks before use. Private mode is not a security boundary against other processes running as your user: anything with your UID that learns the directory can read its token. Use a separate user account or a container for a hard boundary.